For an end-of-day status draft, a brief ahead of a quarterly business review (QBR) or a deal handoff, a startup could connect Claude to Salesforce, Gainsight, Gong, Google Drive and Notion. It could then tag Claude in Slack channels such as #qbr-prep, #customer-handoffs, #standup-summary and #sales-pipeline. Anthropic lists this combination as the example setup for reporting and handoffs in its Claude Tag guide for startups.